Elicitation is a feature of the Model Context Protocol (MCP), defined in the 2026-07-28 specification, that gives servers a standardized way to request additional information from users during an interaction. The request travels through the MCP client, which keeps control over user interactions and data sharing. Elicitation requests can be nested inside other MCP server features, so a server can build an interactive workflow and collect the information it needs dynamically, as the interaction proceeds.